**The `settings` object of a Claude Tag Slack workspace**

`settings`, in the example response of the beta Claude API endpoint Get Slack Workspace (`GET /v1/organizations/claude_tag/slack_workspaces/{id}`), has six members: `enabled`, `environment_id`, `guest_policy`, `instructions`, `model` and `reply_mode`. Two of them, `guest_policy` and `reply_mode`, are objects with a `type` field, shown here with the example values `"allow"` and `"automatic"`:

```json
"settings": {
  "enabled": true,
  "environment_id": "environment_id",
  "guest_policy": {
    "type": "allow"
  },
  "instructions": "instructions",
  "model": "model",
  "reply_mode": {
    "type": "automatic"
  }
}
```